# The iOS Simulator pane in Claude Code Desktop

Claude Code Desktop on macOS can show an iOS app running in Apple's iOS Simulator directly beside the conversation with Claude. This view is called the iOS Simulator pane. It streams the simulated device's screen live and serves two purposes: you can watch Claude run and test the app, or you can tap through the app yourself while Claude keeps working.

**How it appears.** There is no command to type and no setting to enable. The pane opens automatically when Claude builds, installs, launches, or checks your app in a simulator.

**How Claude drives the simulator.** The mechanism depends on where you run Claude Code. In the desktop app, Claude controls the simulator directly. Computer use is not needed there, and you can keep using your screen for other work. From the Claude Code CLI, Claude reaches the iOS Simulator through computer use instead.

**Who can use it.** The pane is in public beta in Claude Code Desktop on macOS. It is offered on five plans: Pro, Max, Ultra, Team, and Enterprise. Two situations exclude it:

- Enterprise organizations that have a HIPAA configuration enabled do not get the pane.
- It isn't available if you use a third-party provider.

Plan and provider therefore both matter. A developer on the Max plan who works on a Mac is eligible, while the same developer using a third-party provider is not.